**Which cloud surfaces support MCP tasks?**

An MCP task is a long job, such as a report export, that an MCP server runs itself. With a claude.ai connector that supports tasks on protocol revision 2026-07-28, tool calls can become tasks in four places:

- Claude Code cloud sessions that you start yourself in Anthropic-hosted environments
- Claude Code cloud scheduled tasks that you create yourself and run in Anthropic-hosted environments
- New sessions started with the **Cowork** option in the message box that run in the cloud
- New chats in the unified Claude experience on Pro, Max, Ultra, Team, and Enterprise plans

Existing chats don't all have tasks. Chats and Cowork sessions in organizations with HIPAA or zero data retention enabled run calls without them.